Everything in a ski resort's lift-maintenance tracker is provisioned from code, including the queue its agent jobs land in. The engineer then looks for an API call that issues a login for the process on the resort's server.

That credential is the environment key, and no API call creates it. On the Claude API, a Claude Managed Agents self-hosted worker (beta) uses this key to authenticate to its environment's queue. It can be generated only in the Claude Console, even when the environment was created through the API: open the environment and click **Generate environment key**. Then export it on the worker host along with the environment ID:

```bash
export ANTHROPIC_ENVIRONMENT_KEY="sk-ant-oat01-..."
export ANTHROPIC_ENVIRONMENT_ID="env_..."
```

If the resort uses Managed Agents through a cloud platform, Console-generated keys don't work. The worker authenticates with that platform's credentials there.